**Q: Prototype works: a Claude managed agent on the Claude API that searches only three approved sites. Now procurement is suggesting Microsoft Foundry. Will the setup carry over?**

Don't plan on it as built. For web domain restrictions, Microsoft Foundry lists only the Messages API, and the same goes for Claude Models on Google Cloud (Google managed).

Restricting domains through Managed Agents is offered in three places: the Claude API, Claude Platform on AWS, and Claude Models on Google Cloud (Anthropic managed). It is in Beta on all three, covers all models, and needs the `managed-agents-2026-04-01` header.

If you do land on Foundry, the listed route is to set `allowed_domains` on the `web_search` tool in a Messages API request, which is Available there for all models.